The policy-redraft skill in Anthropic's claude-for-legal regulatory-legal plugin checks whether a rule is current before redrafting a policy against it, using the same rule-status check pattern as the `policy-diff` skill. It lists three red flags that a rule may not be in force. One is an applicability or compliance date that passed more than 30 days ago with no confirmation that it wasn't delayed. Another is a rule more than 12 months old. The last is a politically contentious final rule, since major rulemakings are frequently challenged.